Citations recalled from model knowledge do not all need equally urgent checking, so a gap analysis can sort them three ways. Pinpoint cites receive `[verify-pinpoint]`. Effective dates, thresholds, phase-in provisions, case holdings, enforcement actions, standards, regulator guidance and delegated or implementing acts receive `[verify]`. Stable references like the Colorado AI Act (C.R.S. § 6-1-1701 et seq.), the EU AI Act (Regulation (EU) 2024/1689) or GDPR Art. 22 receive `[settled]`, a lower priority that does not remove the need to verify before filing. This tiering replaces a single blanket tag in `reg-gap-analysis`, a skill of the AI Governance plugin in Anthropic's claude-for-legal repository.